**Leaving versus ending a Claude Code background session**

There are two ways out of a background session in Claude Code, and they have different effects. Running `/exit` or pressing `←` detaches you without stopping the session. Ending the session's run is done with `/stop`, which applies to the session you're attached to or to one that receives it as a peek reply. After `/stop`, the session's transcript remains, and so does any worktree it had.

```
/stop
```